A developer adopting Claude through a Google Cloud project on October 22, 2026 might ask whether the faster-output option came along. For Claude Opus 5.5 it did: on its launch day, Claude Models on Google Cloud (Anthropic managed), where Anthropic operates the Claude API and Google Cloud Marketplace handles billing, offered fast mode. Claude Opus 5.5 was the only model that announcement named.